A procurement specialist reading about an email security vendor notices that it relies on outside AI models, and she asks whether those model makers may learn from customers' data. For Doppel, which uses Claude models in its phishing defenses, Anthropic's case study says they may not, and the ban appears in two places. Doppel's customer agreement bars any third-party AI provider from training on customer data. Doppel's agreements with those providers also prohibit this use, so the commitment runs both toward the customer and toward the supplier. She can also note the credentials the case study lists: Doppel holds SOC 2 Type II and ISO 27001, 27701 and 42001 certifications.